A research nurse has a Spanish-speaking patient who seems eligible for a trial, and a colleague suggests running the study's first tests today and doing the paperwork afterward. The informed consent guidance in Anthropic's clinical-trial-protocol skill, from the anthropics/healthcare repository, sets a different order: consent comes before any study-specific procedures.

Consent is obtained by the principal investigator or by a qualified, trained designee, so the nurse can take it only in that role. It is given in the participant's native language, at an 8th grade reading level, and without jargon. The process includes a verbal explanation, a written informed consent form (ICF), and time to review, at least 24 hours if possible. The participant's questions are answered, and the person obtaining consent emphasizes that participation is voluntary and that the participant has the right to withdraw.